The Subframe plugin for Claude, a UI design tool listed in the Claude marketplace, has one stated prerequisite: the user needs a Subframe account. Its listing also addresses usage, saying there is "No limit on MCP tool calls, on every plan." MCP tool calls here are calls to the plugin's tools, such as `design_page` or `edit_component`.